A backend developer at a recruiting firm is designing the database table for interview bookings. Each booking will create a Zoom meeting automatically, and he wants to know which values come back so that he can plan the columns.

The REST API skill of the Zoom plugin, a partner-built Claude plugin in Anthropic's knowledge-work-plugins repository, says that creating a meeting through the Zoom REST API typically returns three things:

- `join_url`, which participants use to join with Zoom clients or web join links
- `start_url`, which is for the host and is often time-limited and tied to the host context
- `id`, the meeting number that identifies the meeting

Each value has a different purpose, so he gives each its own column. Candidates get the `join_url`, the interviewer who hosts uses the `start_url`, and the `id` identifies the meeting. The meeting number is also what a Meeting SDK integration generally uses.